An expense-reporting agent usually works from uploaded receipts, but now and then it must click through an airline's website to fetch an invoice. Every other occasional tool in this product is injected as a full definition when needed, and the developer intends to do the same here.

That pattern relies on the Claude API beta `inline-tools-2026-09-15`, where an appended `role: "system"` message defines a tool by value in a `tool_addition` block. During the beta, two tools are excluded: the computer use tool and the browser use tool cannot be defined in a message.

For those, declare the tool in `tools` from the first request, keep that array unchanged, and add the tool by reference when the invoice task comes up. The `inline-tools-2026-09-15` header already covers changes by reference, so `mid-conversation-tool-changes-2026-07-01` isn't needed as well.